An application built on Claude Mythos Preview will not find that model listed for automatic, token-triggered summaries on Microsoft Foundry (hosted on Anthropic) or Claude Models on Google Cloud (Google managed). The Mythos versions listed there are 5.2, 5.1 and 5, and the Claude Fable family has the matching 5.2, 5.1 and 5. These six models get the behavior through threshold compaction, offered in beta on the Messages API.